**Am I right that the launch-watcher agent in the claude-for-legal Product Counsel Plugin filters tickets rather than dumping every upcoming launch on counsel?**

That's correct. For each ticket in its window, the launch-watcher agent runs a lightweight version of `is-this-a-problem`, the plugin's quick triage, against the ticket's title and description. It then surfaces only the tickets that match a "usually requires work" or "usually blocks" pattern in the risk calibration table (the record of what your company's past launch reviews blocked or let through), or that mention one of its trigger keywords. The filtered list is what gets posted to the channel.